# Skills in Claude Cowork, as HubSpot teams use them

At HubSpot, a skill is the form in which a repeatable task gets captured so that Claude Cowork can perform it again without fresh instructions. Four leaders who took part in a Claude customer Q&A showed different uses for the idea.

A skill can hold a person's style. Daniel Jacobson, Director of Product Management for Developer Products, does most of his first-draft work on strategy memos and decision docs. His memo-writer skill stores his voice and his decision frameworks, so a new draft usually needs only a short brief and pointers such as a Slack thread or a meeting transcript.

A skill can also convert one format into another. Tim B., Principal AI Technical Specialist, built one for the blog team's AI enablement hub. He records a Loom and pastes in the transcript, and the skill produces a formatted walkthrough with the video linked automatically. Cowork read his reference material straight from a local folder, which spared him repeated uploads and context-setting, and he said that updating the hub now takes only the time needed to record a Loom.

Repetition is the trigger for Oscar Estrada, Senior AI Creative Technologist. When he will make the same type of document several times he usually creates a skill, and he said this carries him over 80% of the way. He feeds in Slack messages, documents and Asana tasks, and finds it most helpful when Claude states its assumptions and asks its questions before writing.

Sejal Parikh, Staff Product Manager, addressed ownership. Her biggest shift was to regard skills as team assets, not personal ones: "If I've built a workflow that saves me 30 minutes a day, my whole team probably needs it too." Her team shares skills for repeatable tasks so that anyone on it can use them.